Chats are the only place where a user on Claude's Free plan can have Claude send a file to a supported connected app or save a file from one. The rollout to Free was also described as still in progress when Claude's changelog announced the feature. These limits apply to file transfers with connectors on the Free plan specifically.